**What's the most reliable way to confirm whether Claude Tag actually called one of our connected services?**

Use more than one record. Download the relevant hour from the **Network events** tab of the Claude Tag Activity page, which exports outbound requests made through Agent Proxy as JSON. Because that export is best effort and a request can go through without an entry, check the connected service's own audit log as well. Actions Claude takes as itself appear there under the service account you created for the connector.

A third record is available if you are on the Enterprise plan with the Compliance API enabled. In that case, also check the session's transcript, which includes Claude's tool calls and their results.